Pokémon, a long-horizon game, was Anthropic's example of how Claude models improved at using a memory folder, where the model writes context to files and reads them later. Its April 2026 agent harness article reported that Sonnet 3.5 treated memory as a transcript, writing down what non-player characters said rather than what mattered. After 14,000 steps it had 31 files, including two near-duplicates about caterpillar Pokémon, and was still in the second town. Opus 4.6, at the same step count, had 10 files organized into directories, three gym badges and a learnings file distilled from its own failures.